Reviewing a pull request for a weekly research agent, the founder of a two-person invoicing startup spots the number 500 next to USD and comments, "Are we really allowing five hundred dollars for a blog roundup?"

The line came from the deployment file of the Field monitor quickstart in Claude Managed Agents, which caps spending with a `budget` block:

```yaml
budget:
  type: limit
  max_list_cost:
    currency: USD
    amount: "500"
```

The cap is far lower than she feared. A Managed Agents budget amount is expressed in cents, so `"500"` with `currency: USD` means $5. The block has `type: limit`, and the currency and amount are nested under `max_list_cost`, with the amount written as a quoted string. Anyone editing the figure should think in cents too: `"1000"` would be $10.